**Changing a team's parent and finding unassigned users in Zoom Revenue Accelerator**

Placing a team under a different parent takes a PATCH request in the Zoom Revenue Accelerator API, while seeing the unassigned team users takes a GET request:

```
PATCH /zra/team/{teamId}/parent_team
GET   /zra/team/unassigned_team_users
```

In the first path, `{teamId}` stands for the team's ID. The Revenue Accelerator reference that the Zoom plugin carries in anthropics/knowledge-work-plugins names the first operation `MoveTeam` and the second `ListUnassignedTeamUsers`.